The prefix check that the Claude API runs for Claude Fable 5.2 and Claude Mythos 5.2 has a wide scope: the `system` prompt, the `tools`, and every earlier message. It asks whether any of this content, sitting before a thinking block, changed after the model produced the block. Editing an earlier turn therefore invalidates the thinking blocks that follow it. A failed check returns a 400 error, which is one of the breaking changes from Claude Fable 5.1.